Keeping secrets out of version control was the goal when a developer at a fitness-class booking site committed the mail account name for her self-hosted Claude Managed Agents server and planned to supply the password later. She forgot. The server log then carried this line:

```text
mail.username is set and the mail password is not
```

The server found `mail.username`, the account name for signing in to the mail server, without the password that goes with it. She has two ways out. If she intends to sign in, she puts the password in the `CMA_MAIL__PASSWORD` environment variable, which has two underscores after `MAIL`. Otherwise she removes `mail.username`. After either change she restarts the server. The `check-mail` command displays the same message, since this is one of the mail errors.